**Support thread: "Is my $40 session cap set correctly?"**

*Developer:* I use Claude Managed Agents (beta) through the Python SDK. My coordinator has `{"type": "self"}` and a Claude Haiku 5.5 worker in its roster, and dynamic workflows are enabled. I want a $40 cap, so I planned to pass `"amount": "40"` in a `budget` on `client.beta.agents.create`. Will that work, and does it cover workflow runs?

*Reply:* Two parts of that plan need to change.

The `amount` string counts cents. "40" means forty cents, "500" means $5, "2500" means $25.00, and your figure is "4000".

The budget also belongs on the session. `client.beta.agents.create` takes `multiagent`, `model`, `system` and `tools`, whereas `client.beta.sessions.create` takes `agent`, `environment_id`, `async_tools` and `budget`. With `agent` and `env` as your existing agent and environment:

```python
session = client.beta.sessions.create(
    agent=agent.id,
    environment_id=env.id,
    async_tools={"type": "enabled"},
    budget={"type": "limit",
            "max_list_cost": {"amount": "4000", "currency": "USD"}},  # $40.00
)
```

Workflow runs do count against that cap. Since workflows are on, confirm that the coordinator's `system` prompt says when to start a run. A typical line tells it to start a run that reads sources in parallel and combines the findings once a request needs dozens of sources read.

*Developer:* Is the worker billed at my coordinator's Claude Opus 5.6 price because it sits in that roster?

*Reply:* No. A roster entry only points to another agent and passes along none of the coordinator's configuration. Your worker keeps the `model`, `system` and `tools` it was created with, and its tokens are charged at Claude Haiku 5.5 rates. That separate billing is how a smaller worker lowers the cost of the session.